**Q: Does Brightdeck write speaker notes? And how do I change slide content after the first draft?**

Brightdeck, the presentation plugin in the Claude marketplace, lists "Speaker notes on every slide" among its features, so notes cover the whole deck rather than selected slides. For changes, the listing says you can refine slide content in a chat-based conversation. In practice, a person working on a Brightdeck deck in Claude asks in the chat for the revisions they want to a slide's content.